**How to Pick and Write a Version Pin for `anthropic` 1.x (Python)**

A pin is the version requirement that a project declares for a dependency. These steps choose one when moving the `anthropic` Python SDK for the Claude API from 0.x to 1.x.

**1. Find out what the project runs today.** Read the declared `anthropic` requirement, then ask the project's environment which version is installed:

```bash
python -c "import anthropic; print(anthropic.__version__)"
```

If the project is already on 1.x, leave the dependency alone. What remains is cleaning up call sites, the places in the code that use the SDK.

**2. Confirm that 1.x is published.** Either command shows the available releases:

```bash
pip index versions anthropic
curl -s https://pypi.org/pypi/anthropic/json
```

With the second command, the versions are the keys under `releases` in the JSON. Target the newest 1.x release in the list. If the list holds no 1.x release, stop, because a requirement for it could not be installed.

**3. Fall back when the check is impossible.** Without network access, write the specifier `>=1,<2`. It accepts releases in the 1.x major version and excludes 2.x. Record that the pin is unverified so that it can be checked later.

**4. Update the files that hold the dependency.** Manifests and lockfiles at the project root belong to the upgrade along with the code beneath them. Look in `pyproject.toml`, `requirements*.txt`, `setup.py` or `setup.cfg`, `Pipfile`, `uv.lock` and `poetry.lock`. If none of the project's files declares `anthropic`, as in a bare scripts directory or where the package arrives through another dependency, do not create a manifest; upgrade the code and note the install command instead.